Client, vendor and bill records each have named tools in one Claude billing plugin. Four names concern clients: `create_client`, `add_client_contact`, `archive_client` and `client_statement`. One, `archive_vendor`, concerns vendors, and two, `create_bill` and `attach_bill_document`, concern bills. All seven belong to the tool list of BillingMart's MCP server, which connects Claude to a user's BillingMart workspace.